**Three tools to shut off on my Claude Managed Agents agent: the shell plus both web ones. Does that mean three copies of the toolset entry in `tools`?**

One entry is enough. `agent_toolset_20260401` has a `configs` array of per-tool settings, and that array holds as many of these three exceptions as you need:

```json
{
  "type": "agent_toolset_20260401",
  "default_config": { "enabled": true, "permission_policy": { "type": "auto" } },
  "configs": [
    { "name": "bash", "enabled": false },
    { "name": "web_fetch", "enabled": false },
    { "name": "web_search", "enabled": false }
  ]
}
```

That disables `bash`, `web_fetch` and `web_search` together, while `default_config` keeps the remaining tools enabled. Its `auto` policy can pause a call for approval; answer `deny` in unattended runs. Post it to `/v1/agents` with the beta header `anthropic-beta: managed-agents-2026-04-01`.